**Pinning Claude Desktop to a corporate proxy**

An administrator of a third-party (3P) deployment may want Claude Desktop's app and agent traffic to bypass the operating system's proxy settings and use a corporate proxy. Version 1.44121.1 (2026-09-02) supplied two keys: `egressProxyUrl` for a corporate HTTP proxy and `egressProxyPacUrl` for a PAC file that selects the proxy for each request, the latter taking priority if both are present. The app accepted them from just two places, the local configuration file and device management. Cowork's workspace also used the pinned proxy on Windows and macOS.